"Green locally, red in CI" has happened in Anthropic's Ruby SDK when contributors ran a bare `bundle exec srb tc`, a command that skips `examples/` entirely. CI's Sorbet check covers the examples as well as `rbi/`, because it runs `srb typecheck --dir examples`. Anyone who has changed an example, or a signature that an example uses, should run that form, according to CLAUDE.md in anthropic-sdk-ruby. Sorbet is one of three lint tools there, alongside rubocop and `steep check` (RBS).